Renaming, trimming, or inlining a tool declaration is the developer's job when an MCP server's tool breaks the custom tool rules of the Claude Managed Agents API (beta), for example with a name over 128 characters or a schema containing `$ref`. Names and descriptions stay as the server defined them, and most schemas arrive unaltered, because the SDK's client-side MCP helpers preserve them. In Python that helper is `async_mcp_tool()`, used in a self-hosted sandbox worker.